Advisor pairings on DeepSWE, Datacurve's 2026 set of 113 long-horizon engineering tasks in five languages with program-based verifiers, were run by Anthropic on August 7, 2026, twice each. An advisor is a second model that the executor, the model doing the task, can consult. A low-effort Claude Sonnet 5 executor with an advisor scored 23 points above the same executor alone. The pairings used a client-side advisor loop in place of the advisor tool, with identical accounting and advisor tokens metered per request.